After 60+ seconds idle while waiting for input, Claude Code sends a notification that a hook can catch with the `idle_prompt` matcher. A request from Claude for permissions is a different notification type, caught with `permission_prompt`. Matchers like these narrow a hook to one kind of notification. The hooks they attach to are called Notification hooks, as documented in the claude-automation-recommender skill's `hooks-patterns.md` in the claude-code-setup plugin.